`Elicitation` is a Claude Code hook event that runs when an MCP (Model Context Protocol) server requests user input in the middle of a task. Its matcher is compared against the MCP server name, so a hook can target one server. Without a hook's intervention, Claude Code shows an interactive dialog for the user to answer. An `Elicitation` hook can intercept the request and respond programmatically, in which case the dialog is skipped entirely.